**Running one computer use agent on Bedrock and on the Claude API**

A team that sends computer use requests to Claude Haiku 5.5 through two providers may need two different identifiers. The older `computer_20250124` works for neither, as this model rejects it with a 400 error. The model was offered from its October 7, 2026 launch on Claude in Microsoft Foundry, Claude Models on Google Cloud (Google managed), Claude Platform on AWS, Claude in Amazon Bedrock, and the Claude API. Amazon Bedrock requests take `computer_20251124`, whereas Claude API and Google Cloud requests take the `computer_toolset_20260801` toolset.